**Sending long subagent runs to the background automatically**

After roughly two minutes of work, a Claude Code subagent can be shifted into the background without you doing anything. It stays in the foreground, however, whenever Claude lined up another tool call behind it; a queued file edit, for instance, waits until the subagent is done. The same switch lets lengthy MCP tool calls go to the background on their own in non-interactive mode (the `-p` flag), provided you run v2.1.212 or newer. To force this behavior on, give the environment variable `CLAUDE_AUTO_BACKGROUND_TASKS` the value `1`.